An architect evaluating libraries for a multithreaded service asks whether calls will keep their signatures as features arrive, and whether values can move between threads.

The CLAUDE.md guide of the Anthropic SDK for Rust (repository anthropic-sdk-rust) says a method takes one argument, its params, so that an optional parameter can be added later. Normally that argument is `impl IntoParams<Params>`, and the method does not clone params that it only reads. A method whose body is not JSON, such as an upload, takes `Params` or `impl Into<Params>`.

On threading, a public type is `Debug`, and `Clone`, `Send` and `Sync` where it can be. A future that a method returns is `Send`, and `src/lib.rs` asserts the ones callers rely on. Types from another crate enter the public API only on purpose, because they tie the SDK's major version to theirs.